A warehouse-operations assistant runs on Claude Platform on AWS. Its developers already manage permissions and audit logs for their buckets, and they'd like the assistant's conversations handled with those same tools. They also ask what happens to Anthropic's copy.

Enterprise Frontier Safeguards (EFS), which is in beta, fits. On Claude Platform on AWS, EFS customers bring their own storage and keep their data under their own access policies and audit logging. They provide storage for three categories: Sealed Safety Data (prompts, responses, and model reasoning, encrypted in Anthropic's format), Transcripts (readable copies of a prompt and response), and Safety Correspondence (Safety Cases, Safety Notices, and the customer's Safety Case Responses).

As for Anthropic's copy, Anthropic deletes prompts and responses promptly after the relevant response has been generated and they are written to the customer's bucket.